**When the Files beta namespace changed in each SDK**

The beta namespace of the Files API (`client.beta.files` in the Python SDK) changed in two ways at a specific release of each Anthropic SDK. It stopped sending the `files-api-2025-04-14` beta header, and it began returning the stable namespace's shapes under `Beta`-prefixed type names.

| SDK | Changed in |
| --- | --- |
| Python | 1.2.0 |
| TypeScript | 0.122.0 |
| C# | 12.44.0 |
| Go | 1.68.0 |
| Java | 2.59.0 |
| PHP | 0.45.0 |
| Ruby | 1.67.0 |
| Rust | 0.1.0, its first release |